# Reading the data: what a low `max_tokens` does to Claude agents

`max_tokens` caps the length of one response on the Claude Messages API. Anthropic measured different caps on an internal benchmark of repository tasks, with one attempt per task and each model at its default effort. Rows at 16,384 average two runs, rows at 64,000 are single runs, and costs are at list prices.

| Model | `max_tokens` | Ended by the cap | Solved | Cost per solved task |
| --- | --- | --- | --- | --- |
| Claude Opus 5.5 | 16,384 | 25% | 57.6% | $5.38 USD |
| Claude Opus 5.5 | 64,000 | 0% | 75.6% | $5.38 USD |
| Claude Fable 5.2 | 16,384 | 85% | 20.3% | $27.96 USD |
| Claude Fable 5.2 | 64,000 | 2% | 77.4% | $24.42 USD |

The models were measured separately, so compare rows only within a model. For Claude Opus 5.5, the smaller cap left cost per solved task unchanged and solved fewer tasks. For Claude Fable 5.2, it solved far fewer and made each solved task more expensive.

Two mechanisms account for this. First, the cap is invisible to the model, so a lower value prompts no economizing. A turn that needs more room is discarded, and its tokens are still billed.

Second, rare events decide the outcome. Almost every turn ends well under 16,384 tokens, but one that runs longer finishes the entire attempt. Given a higher cap, Claude Fable 5.2 exceeded 16,384 tokens on 1.7% of turns, while a 16,384 cap stopped 85% of its attempts.

The control for saving money is effort, the parameter governing thinking, tool calling and self-verification. Unlike the cap, it is visible to the model.